Some of Hana's clients pay a fixed sum, while others buy a block of her hours. As a freelance web developer, she has overrun both kinds of arrangement without noticing, and deadlines have slipped along the way.

The projects feature of the Bonsai plugin for Claude lets her create projects, set budgets in money or hours, and manage tasks and due dates. The choice of unit fits her two client types: a money budget for fixed-price jobs and an hours budget for blocks of time. Bonsai says work stays on schedule and that a user sees a budget running out before it does. Hana sets one up by asking Claude, as in Bonsai's example "Start a $5,000 website project for Acme." Related tools in the plugin include `create_project`, `create_project_budget` and `create_task`.